**Fitch Solutions plugin for Claude: how many tools, and is there a naming pattern?**

The Claude marketplace listing for the Fitch Solutions plugin shows 18 tools, and every name begins with one of two prefixes. Eight start with `rdr-`, such as `rdr-get-ratings` and `rdr-ask-research`. The other ten start with `cs-`, such as `cs-get-companies` and `cs-get-key-metrics`. After the prefix, 17 of the 18 names continue with `get-`. The single exception is `rdr-ask-research`, which uses `ask-`. The `cs-` group is the larger of the two, by two tools.